Bidders at a charity auction site click the button to enter the live Zoom room and get turned away. The developer on call needs likely causes fast. In the Zoom plugin from Anthropic's knowledge-work-plugins repository, the "SDK Logs & Troubleshooting" reference has a troubleshooting table with two possible causes for a failed Zoom SDK join.

The first is an invalid signature. Its solution is to check JWT generation, paying attention to the token's `exp` and `iat` time values: according to the table, `exp` should be about 10 seconds after `iat`, but `iat` can be up to 2 hours in the past.

The second is that the meeting was not found. Here the developer verifies the meeting number and confirms that the meeting hasn't ended.